**Describing a mounted file before the session exists**

Mounting an upload into a new Claude Managed Agents session means stating which file to use and where it goes, for example `file.ID` at `/data.csv`. A Go program can build that description separately and add it to the `Resources` slice of `anthropic.BetaSessionNewParams` through the union's `OfFile` variant. Only the path needs the `anthropic.String` wrapper. The beta struct holding both values is `anthropic.BetaManagedAgentsFileResourceParams`.

```go
mount := &anthropic.BetaManagedAgentsFileResourceParams{
    FileID:    file.ID,
    MountPath: anthropic.String("/data.csv"),
}
resources := []anthropic.BetaSessionNewParamsResourceUnion{{OfFile: mount}}
```